# Worked example: fixing a digest mismatch in Claude Code

A developer's MCP server offers a `pdf` skill through the Skills extension. She added the server directly with `claude mcp add` under the name `docs`, and she started Claude Code (v2.1.331 or later) with `claude --debug=mcp`.

She begins by entering `/mcp` and selecting **docs**. The screen shows **Protocol** 2026-07-28 and **View skills**, the two things she is looking for. Had Claude Code dropped an entry from the list, the debug log would have named it.

Next she loads the skill by combining the server name and the skill name:

```text
/docs:pdf
```

The load fails. A failed check names one of three things: the size, the checksum, or the header. The checksum is the `digest` in the skill's `skills/list` entry, and the header is the frontmatter of `SKILL.md`. Here the failure names the checksum. She had reworded a line in `SKILL.md` without recomputing its `sha256:` digest, and Claude uses a file only when it is listed and its bytes match.

She updates the `digest` and `size` values for that file. Then she follows the routine for any fix or edit: restart the server, enter `/mcp`, select **docs**, and select **Reconnect**. This time `/docs:pdf` loads.

The successful load leaves two things untested. For a directly added server, Claude Code skips the 32 KiB frontmatter limit and the limits on skills that Anthropic scans, which cover fetch time, file types, and paths. She measures the frontmatter as JSON and goes through the scan limits by hand.